# Improving a working Claude API application from Claude Code

An application that already runs on the Claude API can still cost too much, respond slowly, produce weak results, or carry assumptions from older models. The bundled `/claude-api` skill in Claude Code has subcommands for each concern, typed after the skill name at the Claude Code prompt.

**Cost and speed** are handled separately. `/claude-api cost-optimize`, in v2.1.247 or later, profiles where the project's Claude API spend goes and then proposes savings one change at a time. Its options include prompt caching, trimming unneeded input and output tokens, batch processing, effort, and model choice. `/claude-api latency-optimize`, in v2.1.319 or later, examines existing Claude API code to find where the time goes and proposes changes that shorten how long people wait.

**Quality** is handled by a pair that arrived in v2.1.259. `/claude-api build-eval` builds an eval set for a Claude-powered app. `/claude-api hillclimb` takes an eval that already exists and improves the app against it in iterations. A team with no eval therefore begins with `build-eval`, while a team that has one can go straight to `hillclimb`.

**Leftovers from older models** appear in both text and code, and each has its own audit. `/claude-api prompt-audit` (v2.1.221 or later) flags instructions written for older models in prompts, skills and tool descriptions. `/claude-api harness-audit` (v2.1.335 or later) flags context management and other agent harness code written for older models. The two report in the same way, proposing their fixes as a diff.

A team on v2.1.259 can use `prompt-audit`, `cost-optimize`, `build-eval` and `hillclimb`, but needs a newer Claude Code release for `latency-optimize` and `harness-audit`.